**Q: I'm fairly new to this repo and trying to get my bearings. In Anthropic's browser-use-demo quickstart there's a file called `browser_element_script.js`. What's it for, and is it borrowed from somewhere?**

That script finds elements on a page and handles interaction with them. Its full path is `browser_use_demo/browser_tool_utils/browser_element_script.js`, inside the browser-use-demo of the anthropics/claude-quickstarts repository, and the demo's changelog dates its modification to 9/23/25.

As for borrowing, the changelog gives its original source as Microsoft Playwright element interaction patterns, with no link to one particular Playwright file. It describes the logic as inspired by Playwright's approach to two problems: targeting elements reliably and calculating coordinates.